Lucia manages a marketing agency's Claude Team plan as an Owner. She wants to find her heaviest chat users and see which shared projects are busy, but one newer project is missing from the list.

Analytics > Claude Chat, part of usage analytics for Team and Enterprise plans, covers three areas. Chats shows chats per day, the percentage of users with 1 or more chat, totals and top members. Projects shows projects created per day, the percentage of users with 1 or more project, top members, and the users, conversations and messages for each project. Artifacts shows artifacts created per day, the percentage of users with 1 or more artifact, and the top 10 users.

The project metrics cover classic projects only. Activity in the new version of projects counts toward the product it bills to, with no per-project breakdown in the dashboard.